A clinic draft that arrives with a prominent AI-assisted label, a student review checklist and supervision routing, and that has `[FACT NEEDED]`, `[VERIFY]` and `[UNCERTAIN]` flags placed inline in its text, is the end product of a set sequence. Before drafting, Claude is instructed to pair the document type with a template, collect the facts from case notes and apply jurisdiction formatting. Those steps make up the workflow of the draft skill in the legal-clinic plugin, found in Anthropic's claude-for-legal GitHub repository.